Max effort in the Code tab of Claude Desktop applies to the current session only, following a change in v2.16120.0 (2026-09-29). This matched how the Claude Code CLI treats it. As a result of the change, new Code sessions no longer start at Max. That release also fixed a bug in which changing the effort level in an open session altered which model new sessions start on.